**How the Claude button's CSS handles theme and scale**

Two mechanisms do most of the work in the style block for the Claude button, which starts sign-in with Claude or Linked billing in Claude Platform OAuth (a Beta Service that can change and might not be suitable for production use). CSS variables control the colors, and `em` units control the sizes.

The base class, `claude-button`, reads its fill, hover fill, text and border colors from four variables. A second class assigns new values to those four:

```css
.claude-button-dark {
  --claude-button-fill: #141413;
  --claude-button-fill-hover: #262624;
  --claude-button-text: #FAF9F5;
  --claude-button-border: #73726C;
}
```

The dark button therefore needs both classes on one element: `class="claude-button claude-button-dark"`. The logo color is not among the variables. It is `#D97757` on the dark button, as on the light one.

Scalable sizes follow the pattern `calc(Nem / 14)`, where N is the size in pixels when the text is 14 pixels:

```css
gap: calc(10em / 14);
min-height: calc(40em / 14);
border: 1px solid var(--claude-button-border);
font: 500 0.875rem/1.4286 ui-sans-serif, system-ui, -apple-system, "Segoe UI",
  Roboto, "Helvetica Neue", Arial, sans-serif;
font-size: 0.875rem;
```

Because these values depend on the button's font size, one edit resizes the height, padding, corner radius, logo and gap together. The value `0.875rem` appears twice in the excerpt, and only one occurrence is meant to be edited. Change the separate `font-size` line and leave the size inside the `font` line alone.

Two parts do not follow the font size. The border stays at 1 pixel, and the focus outline keeps its dimensions, however large or small the text becomes.